Late on a Friday, a systems administrator at a game studio has worked through every screen for bringing Claude into the studio's Slack. He clicks the launch button, and the setup page responds with "Couldn't turn on personal connectors in channels. Try again." He wonders whether Claude is live with one feature missing, or not live at all.

On the **Launch Claude Tag** step of Claude Tag setup, this message means the launch didn't finish. Claude Tag isn't turned on until that step is completed, so he shouldn't announce it to the team yet.

The fix is to click **Launch Claude Tag** again. A different message on the same step, "Couldn't add Claude to some channels. Add Claude from Slack instead.", has another meaning: there, Claude Tag is already on.